# Worked Example: Finding the Interaction Requests in Zoom Quality Management

A developer wants an integration that adds an interaction to Zoom Quality Management, lists interactions, and views one of them in detail. The endpoint inventory in `quality-management.md`, part of the rest-api skill of the Zoom plugin in Anthropic's knowledge-work-plugins repository, supplies the method and path for each step.

**Step 1: Start from the base URL.** The reference gives `https://api.zoom.us/v2` as the base URL of the Zoom Quality Management API.

**Step 2: Find the operation that adds.** `POST /qm/interactions` adds an interaction, and its operation ID is `Addinteraction`. Of the six operations in the inventory, this is the only one that does not use GET.

**Step 3: Find the operations that read.** `GET /qm/interactions` lists interactions under the operation ID `ListInteractions`. To view one interaction's detail, the developer uses `GET /qm/interactions/{interactionId}`, whose operation ID is `InteractionDetail`.

Joined to the base URL, the three requests are:

```
POST https://api.zoom.us/v2/qm/interactions
GET  https://api.zoom.us/v2/qm/interactions
GET  https://api.zoom.us/v2/qm/interactions/{interactionId}
```

The first two lines have the same URL and differ only in method.

**Step 4: Check scopes before writing code.** The reference notes that scope names are defined per operation and are frequently granular. The developer therefore looks up the exact scopes on the Zoom API Hub operation page for each of the three operations before implementation.

The canonical OpenAPI JSON behind these paths is published at https://developers.zoom.us/api-hub/quality-management/methods/endpoints.json.